Restarting the browser was the first thing a birdwatching-alert developer tried when the app, which has Claude scan regional sighting boards, began receiving `invalid_request_error`. It made no difference, because neither the browser nor the websites are at fault.

On a request that uses the browser use tool, the Claude API returns this error during validation, before Claude runs. Three places deserve a look:

1. The `browser_toolset_20260801` entry in `tools`, which may hold an option or combination that it doesn't accept.
2. The member `tool_use` and `tool_result` blocks. All of them are validated, so a malformed block from many turns ago counts as much as the newest one.
3. The `model` value, which must support the toolset, as `claude-opus-5-5`, `claude-sonnet-5-5` and `claude-haiku-5-5` do.

A failure inside the browser is a different matter, which the application reports to Claude as a result with `is_error: true`.